# New workspace or existing one? Choosing a path for an EFS customer

Once a customer's Amazon S3 or Google Cloud Storage bucket is connected, a platform company on Claude Platform needs a workspace linked to that customer, meaning one tied to the customer's user profile with Enterprise Frontier Safeguards (EFS) on. EFS is in beta. The path depends on what exists today.

**The customer has no traffic yet.** Create a new workspace for them.

**The customer has traffic in a workspace that isn't linked to them.** Create a new workspace here too, then move the existing traffic into it.

**The customer already has a linked workspace.** A separate procedure covers workspaces already linked to a customer. Follow that one.

**A workspace linked to a different customer is available.** Do not use it. The customer on a linked workspace is fixed, with no option to swap or clear it. Running a new customer through someone else's workspace and user profile routes the newcomer's safety data to the earlier customer's bucket and key.

## What to settle before creating it

Read what EFS changes about a workspace, including its rule against protected health information. Two effects deserve a deliberate yes from whoever approves the work:

* Access Transparency switches on for the workspace, and it stays on permanently.
* The customer's bucket becomes tied to your Anthropic organization as soon as its first attach succeeds.

During the beta, also speak with your Anthropic account team before attaching a customer's bucket. The attach can affect whether Transcripts and Safety Cases arrive in your organization's buckets, your own included.